**Seeing who issued a tool call**

A tool call can come straight from the model, as in traditional tool calling on the Claude API, or from code that Claude writes in the Code Execution environment, which is Programmatic Tool Calling (PTC). The Claude Cookbook tutorial comparing the two approaches (November 24, 2025) displays responses with a Python helper that lists a caller for each tool call. During the traditional baseline run with claude-sonnet-4-6, the model requested `get_team_members`, `get_expenses` and `get_custom_budget` itself, so the helper marked each of those calls "Caller: model (direct)".